**Q: I'm about to take the features quiz in the Claude Academy course for Google Cloud. Should I answer for whichever Claude model I use at work?**

No. Answer for Claude Haiku 4.5. The Claude Academy course "Claude on Google Cloud", which teaches how to use Claude through Google Cloud's Vertex AI, uses Claude Haiku 4.5 as its model, and the "Quiz on features of Claude" tells you explicitly to answer its questions for that model. If you normally work with another Claude model, set that experience aside for the quiz and think about extended thinking, image support, citations and prompt caching as the course presents them for Claude Haiku 4.5.